What carries over to Claude Haiku 4.5 from the Claude API material written for newer models' structured outputs? An application should execute tools only at the `tool_use` stop reason, follow the Strict tool use warning on when to run tool calls, and be ready for the 429 error covered in Schema compilation. Those three items are the exceptions inside guidance otherwise limited to models later than Claude 5.5, and they are valid on Claude Mythos Preview and any model versioned 5.5 or lower.